A data analyst at a Medicaid managed care plan has a spreadsheet of provider identifiers typed in by hand and suspects that some are malformed or belong to no registered provider. Looking them up one at a time would be slow. The NPI MCP connector offers `npi_verify_credentials`, which validates NPIs, the 10-digit numbers that identify providers, as a batch.

As described in the Healthcare MCP Tool Reference of Anthropic's Prior Authorization Review Skill (`anthropics/healthcare` on GitHub), the tool performs two checks. It tests format validity, and it confirms registration status in NPPES, where NPIs are registered. The first check addresses the malformed entries and the second addresses the unregistered ones. For one provider's demographics, addresses, specialties and identifiers, the connector's `npi_lookup_provider` tool is the one to use.